`client.Beta.Sessions.Events.Send` is the Go SDK's beta method for sending events to a Claude Managed Agents session. It takes a context, the session ID and `anthropic.BetaSessionEventSendParams`. The `Events` field of those params is a slice of type `[]anthropic.BetaManagedAgentsEventParamsUnion`. Below, the slice holds one event, a user message.

```go
_, err = client.Beta.Sessions.Events.Send(ctx, session.ID, anthropic.BetaSessionEventSendParams{
    Events: []anthropic.BetaManagedAgentsEventParamsUnion{{
        OfUserMessage: &anthropic.BetaManagedAgentsUserMessageEventParams{
            Content: []anthropic.BetaManagedAgentsUserMessageEventParamsContentUnion{{
                OfText: &anthropic.BetaManagedAgentsTextBlockParam{
                    Text: "Review the auth module",
                },
            }},
        },
    }},
})
```